Sending a PDF to Claude through Amazon Bedrock does not force a choice between the two `bedrock-runtime` APIs. Code that calls InvokeModel can use PDF documents, and so can code that calls Converse. The feature in question is PDF support, which Bedrock provides on both paths. Large documents still have to fit within Bedrock's 20 MB cap on request payloads.